CI can take over the upkeep of an organization's identity-provider registrations and workspace-scoped federation rules on Claude Platform after one human step in the Claude Console. That step creates a federation rule granting a single trusted workload organization-admin access, matched to one exact workload identity and not a broad pattern. From then on, the workload calls the Workload Identity Federation endpoints under `https://api.anthropic.com/v1/organizations/`, either through a federated client or through curl with the exchanged token stored in `ANTHROPIC_AUTH_TOKEN`. Some operations remain unavailable to federated tokens. The rule's OAuth scope is `org:admin`.